A marketer who needs a blog post, landing page copy, emails and ad copy that all sound like their company can follow a Claude Cowork workflow that takes roughly 10 minutes. Claude Academy publishes it as the marketing use case "Create on-brand content." It covers setup, a prompt to copy into Claude, and ways to make the drafting repeatable.